**Does an effort-setting system message add anything Claude sees at that spot?**

*I've got a `role: "system"` message with empty content whose only job is setting the effort level. Does it show up in the prompt, and do placement rules bind it?*

Nothing renders at its position, and the Claude Messages API gives it looser rules: it may open `messages` or follow a turn of any kind. One condition remains, which is that it goes after everything already sent.

That freedom depends on its neighbors. Consecutive `system` messages are judged together, so if an adjacent one carries `text`, `tool_addition` or `tool_removal` blocks, the whole group must meet the content placement rules. The group then can't come first or follow an ordinary `assistant` reply.